**Design principles of the `build-mcp-app` widget templates**

An MCP app is an MCP (Model Context Protocol) server that adds interactive widgets, rendered inline in chat, to its tools. The `build-mcp-app` skill, one of three skills in the `mcp-server-dev` plugin in the GitHub repository anthropics/claude-plugins-official, ships a reference file named `widget-templates.md`. It holds minimal HTML scaffolds for common widget shapes, among them a single-select picker, a confirm dialog and a progress bar for long-running work. The developer is meant to copy a scaffold, fill it in and ship it.

The first principle concerns how the client library reaches the page. Every template uses the `App` class from `@modelcontextprotocol/ext-apps`, and every template inlines that class at build time. The reason is the iframe in which a widget runs: its CSP (Content Security Policy) blocks script imports from a CDN.

Inlining works through a single placeholder. A widget is static HTML containing the comment `/*__EXT_APPS_BUNDLE__*/`, and at server startup that comment is swapped for the `@modelcontextprotocol/ext-apps/app-with-deps` bundle, rewritten so that it exposes `globalThis.ExtApps`. The widget script therefore opens like this:

```html
<script type="module">
/*__EXT_APPS_BUNDLE__*/
const { App } = globalThis.ExtApps;
```

The second principle is that the templates use no UI framework, and this is deliberate. In the reference's words, "widgets are small enough that React/Vue hydration cost usually isn't worth it." The scaffolds consist of a short `<style>` block, a few elements such as a list, two buttons or a bar, and direct DOM calls like `document.getElementById`.